**Reviewing a colleague's Python PR that reads our EFS bucket status. Which SDK call and fields should I expect to see?**

For Enterprise Frontier Safeguards (EFS, in beta), the Python SDK fetches one bucket's External Storage, Anthropic's record of a customer-owned bucket, by its ID:

```python
client = anthropic.Anthropic()

storage = client.beta.organization.external_storage.retrieve(
    "estrg_01SDCCSbTxrXDpWc1phhtcfK"
)

print(f"status: {storage.status.type}")
```

`storage.status.type` holds the status. When that status is `available` or `active`, `status.healthy` says whether the bucket passed its latest check, and the Claude Console displays `false` as **Failed last check**. Flag any code that treats `healthy` being `true` as proof of working storage, since it can stay `true` after the bucket stops working. New objects under `slab/` are the signal to watch.